`--min-idle`, when set, causes the `spawn-runner` hook in Claude Code self-hosted environments (public beta on Team and Enterprise plans) to receive pre-warming requests. Each one boots a standby runner ahead of any specific session. The standby registers unbound and claims queued work the way a fixed-fleet runner does. On these requests `CLAUDE_RUNNER_SESSION_ID` and `CLAUDE_RUNNER_SESSION_UUID` are empty, `CLAUDE_RUNNER_CLIENT_PLATFORM` is unset, and `CLAUDE_RUNNER_ATTEMPT` is `0`. That last variable is a per-session counter for logging, not a retry or request count, and a request for a session can carry `0` too.